**Our dashboard shows a spinner until the session goes idle. With dynamic workflows on, when can I expect that idle to arrive?**

In Claude Managed Agents (beta) multiagent sessions, it depends on the state of the workflow runs, the multi-thread jobs your agent starts. A run that is running holds the session at `running`, including stretches when none of its threads is working. During that time the only `session.status_idle` you can receive is one with `requires_action`, which means no thread is working and one is waiting on your client.

Idle runs don't hold the session at `running`. Once every open run is idle, the session can report `idle`, either at the budget (`budget_reached`) or after an interrupt. Your spinner may stop at that point while runs are still open.